The ChatAndBuild case study, Anthropic's account of a no-code AI app platform, described three barriers in AI development before Claude. Traditional platforms required extensive coding knowledge, which limited AI creation to technical specialists. Non-English speakers faced inconsistent language support. Users who invested time building AI expertise lost everything when switching platforms, caught in what the study called a rental economy with no ownership of their digital intelligence.